A toy maker recently bought a board-game publisher, which has its own Claude organization but now sits behind the parent's decrypting gateway. That gateway holds a list of the Claude organizations that the network may use. The publisher's developer, connecting Claude to a playtest database, proposes that every Anthropic hostname skip decryption.

The list is Tenant Restrictions, a network-level access control, and it sets two conditions for a Claude Enterprise MCP tunnel behind a TLS-intercepting forward proxy. First, `api.anthropic.com` stays under interception, so the blanket bypass is out. Second, the organization that owns the tunnel, here the publisher's, must be included in the Tenant Restrictions list. Both conditions apply whether the team exempts the tunnel client's hostnames, `elm.relay.anthropic.com` and `maple.relay.anthropic.com`, or has the proxy inspect all connections.